# Troubleshooting a Team That Shares an AI Agent

These entries apply the guidance in Claude Academy's course "Building Effective Human-Agent Teams" to problems on teams where people and AI agents work together.

**The agent ignores something that everyone on the team knows.**
Check whether that knowledge was ever recorded where the agent can reach it. To an agent, information that is unwritten or inaccessible does not exist. Work in public and give agents broad context.

**The agent does only what it is asked and offers nothing more.**
The team may lack a north star, the written goal that it works toward. Setting one makes agents more proactive, since an agent that knows the goal can bring useful work toward it. Humans always set the north star, so a person has to write it.

**A recurring job keeps getting dropped.**
Every member, human or agent, should have a defined role and the right tools for the job. One of the course's reflection questions locates the gap: which recurring job on the team has no clear owner today?

**The agent proposed work that nobody requested, and the proposal sits unanswered.**
The course's other reflection question covers this case: who on the team would say yes or no to an agent's unrequested proposal? Answer it with a name.

**The team cannot agree on how much independence the agent should have.**
Trust is built over time. Grant autonomy in proportion to the reliability that the agent has demonstrated, and expand it deliberately from there.